A backend developer accepts that big screenshots should be shrunk before they reach Claude. What he lacks is a working example, especially of keeping click positions correct after the picture changes size.

The Anthropic Computer Use Demo, in the anthropics/claude-quickstarts GitHub repository, contains one. Its `computer` tool implementation demonstrates how to scale both images and coordinates from higher resolutions to the suggested resolutions. Both halves matter to him, since the model interacts with the scaled image while the real display keeps its original resolution.

The demo's README explains why scaling belongs in the tool. It does not recommend sending screenshots above XGA/WXGA, and it says that relying on the API's image resizing results in lower model accuracy and slower performance than implementing scaling directly in your tools. He can read the `computer` tool code as a reference for his own.